**Q: Sellers write their own listings on our platform. How do I keep a nasty one from hijacking the shopping agent?**

Anthropic's September 2026 commerce agents guide treats every backend read as untrusted input. Third-party tool results, including listings, reviews, policies, seller messages, and stored memory, go through one sanitizer and are wrapped in a fence with a fixed label before the model sees them. The sanitizer strips control and bidirectional characters, removes anything imitating the fence markers, defuses text imitating a conversation turn or tool call, and caps the size. This is designed to stop a hostile listing from impersonating the system or filling the context. The prompt supplies the other half: fenced text is material to report on, never to act on.